**Java dev here. Is `exhausted` its own event type in Claude Managed Agents, and does it always mean the turn stopped?**

Neither. In Managed Agents (beta), the event is `session.error`. It counts as an `exhausted` error when its `retry_status` has the type `exhausted`. In Java the field is `retryStatus`, as in PHP, while C# and Go use `RetryStatus`.

In a session with async tools, not every such error is a stop. The difference matters: after most stops the agent's scripts stay open, whereas some `exhausted` errors end the thread's scripts instead and aren't classed as stops. Seeing the `exhausted` type alone doesn't tell you whether scripts are still open.